An agent's own web search and web fetch restrictions decide what that agent can read once web tools (`web_search` and `web_fetch`) are enabled on a self-hosted Claude Managed Agents server. These per-agent restrictions work the way they do on the hosted Claude Managed Agents service. Enabling the tools on the server makes them available, and each agent's restrictions then govern which content it reaches.